A training coordinator named Mei prepares a quarterly slide on how colleagues work with Claude. She wants one panel on the reusable capabilities people draw on and another on the pieces of work they produce, and she has a data analyst ready to write Python for her.

The analyst can use the Anthropic Python SDK, whose organization analytics include separate lists for skills and for artifacts.

```python
# client: an Anthropic Python SDK client
skills = client.organization.analytics.skills.list(**params)
artifacts = client.organization.analytics.artifacts.list(**params)
```

For skill activity, the request is GET /v1/organizations/analytics/skills and the result is `SyncPageCursor[AnalyticsSkillActivity]`. Artifact activity comes from GET /v1/organizations/analytics/artifacts as `SyncPageCursor[AnalyticsArtifactActivity]`. Each result is a cursor-based page of records with its own type, so Mei's two panels map to two calls. Both methods sit directly under `analytics`.